Anthropic's 2026 Agentic Coding Trends Report describes how engineers have decided what to hand to AI. Historically, they tended to delegate tasks that were easily verifiable or low-stakes, such as quick scripts to track down a bug. The more conceptually difficult or design-dependent a task was, the more likely they were to keep it or work through it collaboratively with AI. The report notes that this pattern is shifting quickly as models improve.